# Questions and answers about dictation on Claude Mobile

**What is dictation, and who can use it?**
Dictation converts what you say into a written prompt in Claude for iOS and Claude for Android. All Claude users have it, across the Free, Pro, Max, Ultra, Team and Enterprise plans. Languages other than English are supported in beta.

**Will Claude answer out loud if I dictate?**
No. A dictated prompt gets a text reply. The feature that talks back is voice mode, a complete spoken conversation between you and Claude that can also use your connected tools. The two are separate features.

**Does Anthropic keep the audio of my dictated prompts?**
By default it does not. The recording is deleted after the speech has been turned into text.

**If the audio is deleted, does my prompt disappear too?**
No. The written version of the prompt is saved in your chat history.

**Can I let Anthropic use my recordings?**
On the Free, Pro, Max and Ultra plans, you can opt to share your dictation recordings. Anthropic uses them to help improve both dictation and voice mode.

**Is the list of plans for sharing the same as the list for dictation itself?**
The lists differ. Dictation is available on six plans, including Team and Enterprise, while the choice to share recordings is offered on Free, Pro, Max and Ultra.